**Q: Am I right that Anthropic suggests engineers start with Claude Code planning rather than letting it edit straight away?**

Yes. Anthropic's AI-native SDLC playbook (August 2026) makes Claude Code plan mode the default starting point for the Build stage. In plan mode, Claude can read the codebase without changing anything. The engineer supplies the approved spec.md (the requirements and design spec), lets Claude interview them, and corrects the plan before code is written. The approved version is committed as plan.md for later stages to check against.

The playbook contrasts this with traditional practice, where the approach stays in the engineer's head or at best a ticket comment. There, the first thing a reviewer sees is the finished diff, and by then rework is slow.